**Worked example: three obstacles in one fallback credit integration**

A developer is adding fallback credit, a Claude API beta, to a chat backend. A refusal can carry a credit token, and the backend returns it as `fallback_credit_token` on a retry to a permitted fallback model.

Her first test sends the token as an object and gets a 400 `invalid_request_error`:

```text
fallback_credit_token: Input should be a valid string
```

The object form depends on the `fallback-credit-2026-07-01` beta, which her test lacked. She could have sent the token as a plain string. She chooses to send the beta, and she adds it to both the first request and the retry so that their betas agree.

The second test fails differently:

```text
fallback_credit_token: does not belong to this organization
```

Her retry client was configured with credentials from another organization. This error is also a 400, and it clears once the retry uses the credentials that sent the refused request.

Later, a teammate reports that some tokens still aren't being redeemed. To see the cause, she runs a test that sends the token with `mode: "best_effort"` and then reads `reason` in the response. She keeps the number of such tests small, because each of these requests is billed like real traffic.

One case remains unexplained after that. She opens a support request and includes the request ID of the refusal along with the request ID of the retry.